**`summary.json` fields and `target` values**

`summary.json` holds header information for one variant (the baseline or a later round) in a `/claude-api hillclimb` report on a Claude-powered app. Despite the name, it contains no aggregate statistics; the report recomputes those from `results.jsonl`. Every field is optional.

```json
{ "description": "Enable web_search tool",
  "target": "system_prompt",
  "suspicious": "val lift not replicated on a second seed" }
```

`target` takes `"system_prompt"`, `"skill"`, `"tools"` or `"code"`.